A customer that routes model traffic through its own proxy or gateway takes on extra duties at the Red Team Access and Specialized Access levels of Anthropic's Cyber Verification Program. Nobody other than Approved Users, the people approved to use the grant, and their workload identities may get through it. The proxy needs its own credential, and that credential has to be short-lived. Viewing of its logs and transcripts is limited to Approved Users plus the customer's security, IT-administration, or trust-and-safety teams. These conditions make up the requirement titled Gateways.